Seeing who is on a Datadog team requires the team's ID in the path `GET /api/v2/team/{id}/memberships`, while the teams themselves are listed by `GET /api/v2/team`. For the role-based access control (RBAC) roles, the call is `GET /api/v2/roles`. All three are v2 `GET` endpoints recorded in the Datadog API reference that comes with the datadog plugin's `datadog-api` skill in Anthropic's claude-tag-plugins repository.

```
GET /api/v2/team/{id}/memberships   # team membership
GET /api/v2/team                    # list teams
GET /api/v2/roles                   # RBAC roles
```